A logistics company runs a route-planning agent with Claude Managed Agents, and its file and bash tools execute on the company's own worker in a `self_hosted` environment. The team wants the agent's scripts to call a mapping service with an API key that the sandbox never actually sees.

Vaults, the Managed Agents credential store, offer a credential type for that pattern, `environment_variable`. Code in the sandbox sees an opaque placeholder, and the real secret is substituted when the request leaves, at egress.

This credential type is not supported with self-hosted sandboxes. The substitution requires Anthropic-managed egress, so the company cannot use an `environment_variable` credential while the sandbox is self-hosted. The team has to weigh this when picking an environment type: in `cloud` environments Anthropic runs the prebuilt tools on the session's container, whereas `self_hosted` rules this credential type out.